After saving a lead agent and its helpers for a home-renovation planner, Mei went looking for the session argument that says which helpers take part in a given job. She could not find one.

No such argument is needed. In Claude Managed Agents (beta), the roster, meaning the agents a coordinator may delegate to, is declared in the coordinator's `multiagent` field when that agent is created or updated. A session resolves the roster from the coordinator's config, so `sessions.create()` receives only the coordinator's ID as `agent`, as it would for any other agent. In Python:

```python
session = client.beta.sessions.create(
    agent=planner.id, environment_id=env.id, async_tools={"type": "enabled"},
    budget={"type": "limit", "max_list_cost": {"amount": "1000", "currency": "USD"}},
)
```

The `budget` is there because her coordinator has dynamic workflows on, and such sessions should get one. The amount is in cents, so "1000" is $10.